**We're about to hand the Anthropic Python client a custom `http_client`. Could that affect anything the SDK does for quiet connections?**

It can. The Anthropic Python SDK sets a TCP socket keep-alive option on its own. The purpose is to reduce the impact of idle connection timeouts, because some networks might drop a connection that has been idle for a certain period. Passing a custom `http_client` option to the client is the way that setting can be overridden, so check the keep-alive behavior of whatever client you supply.

The option lessens the problem on some networks and is not a guarantee against dropped connections. For longer-running requests to the Claude API, consider the streaming Messages API, and avoid a large `max_tokens` value on non-streaming calls.